`/ai-governance-legal:use-case-triage`, a command in the ai-governance-legal plugin of the anthropics/claude-for-legal repository, takes a proposed AI use case and runs it against the team's use case registry, the table in the practice profile that records which use cases are approved and on what conditions. The outcome is approved, conditional or not approved. The plugin's cold-start-interview skill suggests making this the first task after setup: triage one real use case from the backlog.

```
/ai-governance-legal:use-case-triage
```